**`--campaign-id` and `--adset-id` on `quickdesign meta publish`**

`--campaign-id <id>` directs the QuickDesign CLI's `quickdesign meta publish` command to place ads in an existing Meta campaign instead of creating a new one. The optional `--adset-id <id>` narrows the target to an existing ad set. Campaign ids come from `quickdesign meta campaigns`, which takes an ad account, and ad set ids come from `quickdesign meta adsets`, which takes a campaign id.

```bash
quickdesign meta campaigns --account act_X --human
quickdesign meta adsets --campaign <campaignId> --human
quickdesign meta publish … --campaign-id <id> [--adset-id <id>] …
```